People from competing organizations often work side by side on the Model Context Protocol (MCP), so the project has antitrust rules at two levels. How its meetings and standard-setting discussions run is defined by the project's own Antitrust Policy. In addition, the project's legal form, Model Context Protocol a Series of LF Projects, LLC, places every participant under the LF Projects policies and the antitrust policy among them.